Writing search-ad copy for Google and Microsoft, or refreshing copy that already exists, has a dedicated skill in the Adspirer Search Ads plugin for Claude. Three things shape how it works: it uses brand evidence, it uses supported formats, and its updates are approval-controlled. Adspirer calls this skill `adspirer-search-creative`.